`MockTransport` fakes HTTP at the transport level: a client is built around a handler that receives a request and returns a response. For tests against `anthropic` Python SDK 1.x, which runs on the `httpx2` fork of `httpx`, such fakes need only their imports changed to `httpx2`. They do not patch `httpx`, so they do not need `httpx2.alias_httpx()`, unlike `respx` and similar tools.

```python
import httpx2

def handler(request: httpx2.Request) -> httpx2.Response:
    ...

http_client = httpx2.Client(transport=httpx2.MockTransport(handler))
```